Shell quoting can damage inline JSON badly enough that Claude Code mistakes it for a filename. The rule behind this is that an `--agents` value is treated as a path when it neither starts with `{` nor parses as valid JSON. Claude Code then looks for a file there and finds none, just as it would with a mistyped path. Either way, review the quotes or the path before rerunning a `claude` command that printed `Error: --agents file not found: <path>`.